An elevator-servicing company tracks quirks for 14,000 lifts. Two developers disagree about how the dispatch agent should keep its notes: one proposes a single giant document, the other one document per lift.

Both plans hit limits of memory stores, the beta Claude Managed Agents feature that keeps text documents across sessions. Each document, called a memory, is capped at 100 kB, roughly 25k tokens, which rules out the giant file. One store holds a maximum of 10,000 memories, so 14,000 per-lift files would not fit in a single store. The recommended structure is many small, focused files rather than a few large ones. A file per building keeps each memory focused and the count lower, as in this Python call, where `store` is an already created memory store:

```python
client.beta.memory_stores.memories.create(
    store.id,
    path="/harbor_tower.md",
    content="Lift 2 door sensor sticks in cold weather.",
)
```